**Q: Sign-in to our remote MCP server from Claude Desktop fails with AADSTS9010010. Fix?**

Microsoft Entra ID can return that error when it rejects the OAuth `resource` parameter. For third-party (3P) deployments, Claude Desktop v4.29.0 (2026-10-27) added `oauth.omitResource` to remote `managedMcpServers` entries for identity providers that reject this parameter.

The option has three requirements:

- `oauth.clientId` is set.
- `oauth.scope` is an API scope.
- There is exactly one sign-in server.

If any of the three is missing, Claude Desktop does not load the server. So if the connector disappears after you add `oauth.omitResource`, check the client ID, the scope and the number of sign-in servers first.